A survey-analysis firm wants Anthropic out of the S3 bucket it hosts for Claude data, without losing what is stored there. With the Enterprise Frontier Safeguards (EFS) bucket Terraform file, it reads "Stop using your bucket" in Anthropic's documentation, then removes only the seven IAM roles and their policies:

```bash
AWS_REGION=us-east-1 terraform destroy "-target=aws_iam_role.anthropic" \
  "-target=aws_iam_role.transcripts_and_review" \
  -var "bucket_name=<bucket name>" -var "organization_id=<organization id>" \
  -var "region=us-east-1"
```

The region and values match the original apply, so us-east-1 changes if the firm applied elsewhere, and `user_profile_id` is passed if it was used. Terraform's warnings about `-target` are expected.

The bucket, its lifecycle rules and the KMS key remain. Transcripts and review files keep expiring, while retained data stays until the firm deletes it. Running `terraform apply` later with the same values creates the roles again.